**Checklist, please: Claude returns `400` once I add a user profile ID to the request. What should I rule out?**

A `400` of type `invalid_request_error` can mean that the check on the end customer's `uprof_` ID failed. Cases include these:

1. The ID is malformed.
2. Outside Microsoft Foundry, the request and the user profile come from different organizations, even if both are yours.
3. On a Microsoft Foundry deployment hosted on Anthropic, the organization that holds your Foundry resource isn't linked to the organization that created the user profile.

This check runs on the Claude API, Claude Platform on AWS, Claude Models on Google Cloud (Anthropic managed), and Foundry deployments hosted on Anthropic. The three cases are examples and not a complete list.